`claude remote-control` reports how it ended through its exit status, an improvement made in Claude Code 2.1.325. It exits with status 4 when it stops by itself, although single-session runs still exit 0. It exits with status 69 when it can't register. These statuses exist so that a service manager can start the command again.